# How to set up the Claude Code Migration Kit

The Claude Code Migration Kit supplies prompts, templates and scripts for language migrations with Claude Code. These are the setup steps.

1. **Clone it** inside or adjacent to the repo being migrated:

```
git clone <kit> ./migration-kit
```

2. **Load the operating manual.** Copy or `@`-import the kit's `CLAUDE.md` into the target repo's `CLAUDE.md` before the six migration steps begin. Every session reads it.

3. **Optionally install the skill**, then replace `[kit path]` inside the installed SKILL.md:

```
cp -r migration-kit/skill ~/.claude/skills/code-migration
```

4. **Run the feasibility check.** Open Claude Code in the target repo, fill the placeholders in `prompts/00-feasibility.md` and paste it. It returns a read-only report ending in a verdict, which may be "Don't migrate". Continue only if it says go.

5. **Secure a judge before Step 1.** The judge is what checks the migrated code's behavior. An existing test suite qualifies if it hits the public surface or already lives in a third language; carry it into Step 6. Tests that import internals which die with the old language do not qualify, so run `prompts/00b-judge-setup.md` to build a portable parity harness. Validate it against the original code and against deliberately broken code before any translation.

6. **Install the denies yourself before prompt 03.** Copy `templates/settings.json`, which holds the bans on expensive operations, to the target repo's `.claude/settings.json`. Step 2's pilot needs the denies live. The file stays active through Step 4 (prompt 05), and test denies are re-activated for Step 6's fix loops. Prompts 03 and 04 verify it exists and stop without it; one early test run silently skipped this step and nothing caught it.

7. **Work prompts `01`–`06` in order**, one gate at a time.